Olu maintains a community SDK for the Model Context Protocol (MCP). A user reports that the library drops the list of optional add-ons during the opening handshake on protocol version `2025-11-25` and calls this a violation of the specification. Olu searches the published schema and cannot find the field at all.

The field is `extensions`, where peers advertise MCP extensions, the optional additions to the protocol. For versions `2025-11-25` and earlier it is not part of the published schemas, and supporting it is not required for conformance, so omitting it does not make Olu's SDK non-conformant. Extensions became official only in `2026-07-28`. The request is still worth accepting: SDKs that can carry `capabilities.extensions` through `initialize` are encouraged to do so, so that extensions work consistently across protocol versions. In practice that means passing `params.capabilities.extensions` in the request and `result.capabilities.extensions` in the response.